**Sessions and scheduled deployments compared**

Claude Managed Agents is available through Claude Models on Google Cloud (Anthropic managed), the offering in which Anthropic runs the Claude API while Google Cloud handles access and billing. Two kinds of object keep agent work going there: a session, which runs once it is created, and a scheduled deployment, which runs on a schedule.

| | Running session | Scheduled deployment (beta) |
|---|---|---|
| When access is checked | At creation | At creation |
| After its creator loses Google Cloud access | It doesn't stop | It keeps running, with no re-check on each scheduled run |
| How to stop it | Send a `user.interrupt` event | Pause, update or archive it |

The middle row has a practical consequence. Removing a user or rotating a service account leaves that identity's existing work running, so either change calls for a review of the sessions and deployments the identity created.

Stopping a session takes three ordered steps. First comes the `user.interrupt` event, with no `user.message` event sent afterward. Next comes a wait for the status to reach `idle`. Finally, a session that is no longer needed can be archived or deleted.

Scheduled deployments belong to a larger set of beta Claude Managed Agents features on this offering. The set also includes agent configurations, permission policies, vaults, GitHub access, memory stores, session budgets, outcomes, event deltas, async tools and multiagent orchestration, the last of which covers dynamic workflows and session threads. Certain Messages API features work with Claude Managed Agents as well, the Files API and the MCP connector among them; each feature page's **Availability** section has the details.